An architecture firm's developer adds a "remove project" button to an admin panel that so far has only displayed data from Claude Platform's Compliance API. Clicking it yields 403 Forbidden, and clicking again yields the same. A 403 is not worth retrying unchanged. The usual fix is to create a key that carries the missing scope (the permission the call requires) or to use the right type of key, and then resend. When a scope is missing, the response is a `permission_error` whose message lists the scopes held and the scopes needed. Deletes have one more possible cause: a 403 from a project or file delete can mean that organization settings refused the delete. The developer should consider that case before concluding that the key is at fault.